Delight.ai, which builds AI agents for customer support on Sendbird's messaging, voice, and video infrastructure, had three next directions according to Clara Park, a software engineer on Sendbird's AI/ML team. She called Zero-Touch Improvement the biggest: an agent that learns continuously, with fixes happening without a human in the loop. The second push she named was voice, where latency is central. The third was memory, so that an agent already knows a returning customer's history.